# Decision guide: when the hiring-screener skill must wait for the owner

The hiring-screener skill in Anthropic's Small Business plugin gives Claude rules for the steps of onboarding that commit a business to something. These questions decide what happens next.

**Is the offer letter complete?** It has to state the role, start date, pay, classification and reporting line, along with any conditions, such as a background check, license verification or probation period.

**Has the owner confirmed the numbers in it?** If not, the offer is not sent. The skill's reasoning is that an offer letter is a commitment, and "a wrong rate in writing is a conversation nobody wants to have twice."

**Is DocuSign connected?** If it is, the letter is routed for signature. If it is not, Claude is to produce the DOCX and PDF, and the owner sends them. In both cases the owner approves the exact document and the recipient before it goes anywhere.

**Is the classification clear?** Classification means whether the role is employee or contractor, and exempt or non-exempt. Where that is genuinely unclear, Claude is told to say so and direct the owner to their accountant or counsel. The skill calls a wrong answer a real liability and says it is not the place to decide the matter.

**Has the owner said yes to each payroll value?** The handoff to the `payroll-prep` skill and Gusto carries six values: legal name, start date, pay rate and basis, classification, work location, and pay schedule. Claude is never to create a payroll record automatically. It shows the values, collects an explicit yes on each, and then hands off. Wage, classification and start date have legal and tax consequences, and a misclassification is expensive to unwind months later.